A product director is sketching a roadmap for a chat assistant inside her company's software, and her executives want to know how long comparable projects have taken to reach real users.

One reference point is n8n, the workflow automation company. Its AI Workflow Builder is a chat interface, built on Claude, in which users describe what they want to automate and receive an assembled workflow. According to the Claude customer case study on n8n, the first iteration took roughly two months from concept to production.

The director should note the background to that number. n8n had been shipping AI features since 2023, so the builder was not its first AI work. The two months also cover only the first iteration: the architecture evolved after launch into a multi-agent system, in which specialized agents manage different tasks.